"What should I call this package, where is its entry file, and which Node release do I tell people to install?" asks Mei, a student tidying up an MCP server for her university's room-booking API. The project already depends on v1 of `@modelcontextprotocol/sdk`.

The v1 Node/TypeScript MCP guide in the mcp-builder skill of Anthropic's anthropics/skills repository answers with a package.json template. The name follows the pattern `{service}-mcp-server`, which the guide requires in lowercase with hyphens, as in `github-mcp-server`. The template sets `"type": "module"`, points `"main"` at the compiled `dist/index.js`, and requires Node `>=18` under `engines`.

```json
{
  "name": "{service}-mcp-server",
  "version": "1.0.0",
  "description": "MCP server for {Service} API integration",
  "type": "module",
  "main": "dist/index.js",
  "engines": {
    "node": ">=18"
  }
}
```

Mei replaces the placeholders with her service's name. The guide is only for existing v1 projects; new servers use the v2 guide.